Financial Analysis is a written section of the report that Task 5 (Report Assembly) of the initiating-coverage skill produces. The skill is in the equity-research plugin of Anthropic's anthropics/financial-services repository. Running 1,200-1,800 words, Financial Analysis is meant to analyze historical performance from the financial model and discuss trends in revenue, margins and cash flow. Claude is also instructed to reference specific charts and tables and to lead with numbers.